Breakpoint placement in Claude prompt caching follows one rule: set `cache_control` on the last block whose prefix, meaning everything from the start of the prompt through that block, is identical in all the Messages API requests meant to share a cache. Some prompts end in a varying suffix, such as timestamps, per-request context or the incoming message. For those, the breakpoint goes at the end of the static prefix and stays off the varying block.